The wait tool gives Claude a way to pause during async tool use on the Messages API. Async tools, stable on select models like Claude Fable 5.1, let a slow tool call stay open while the conversation continues. When the model has nothing left to do or say until a result arrives, it calls the wait tool. The application is responsible for both ends of it: declaring it in `tools` and answering Claude's calls to it.